The head of a customer support team depends on a ticketing service and assumes the vendor would make it up to him if the service went down. Legal's review says "SLA credits capped at 10% of monthly fee," which doesn't tell him much. These credits are what the vendor gives back when the service goes down.

The stakeholder-summary skill, in the commercial-legal plugin of Anthropic's claude-for-legal repository, gives Claude this business translation of the finding: "If the service goes down, we get a small credit back. It won't cover the cost of the downtime to the business." The wording drops the percentage and the legal shorthand and states the consequence. The support head learns that an outage earns only a small credit and that the credit will fall short of what the downtime costs the business.